**So with the ZoomInfo plugin, Claude is answering from ZoomInfo's data rather than just guessing, right?**

That matches what the plugin's listing in the Claude marketplace claims. It says that Claude works from ZoomInfo's "resolved context graph" when it uses the ZoomInfo plugin, and that the answers are therefore "grounded in your live B2B reality, not generic guesses." B2B here means business-to-business. The claim about grounding is the listing's own description of the product. It applies when Claude is working through the plugin, which requires a ZoomInfo account and a connection to the hosted ZoomInfo MCP server.